The eval-audit-and-sweep guide aggregates five metrics for each cell (one model and parameter combination) of a sweep:

```
pass_rate = passes / n_examples
cost_per_task = mean of (input_tokens * price_in + output_tokens * price_out) / 1e6
cost_per_success = total_cost / passes
seconds_per_success = total_agent_generation_seconds / passes
p50_latency = median agent_generation_seconds per task
```

Prices are the current per-model $/MTok rates, and both per-success figures are infinite when there are zero passes. The guide calls `cost_per_success` and `seconds_per_success` usually the two numbers that matter most, because they fold quality and efficiency into one figure.